Step 5 of the `/written-consent` skill, in the corporate-legal plugin of Anthropic's claude-for-legal repository, is the output step, and it produces four items. The first is the consent draft, complete and ready to review and circulate. The second is a signatory checklist. The third is a set of review prompts to check before circulating. The fourth is a pre-execution note that is prepended to the draft. The skill drafts unanimous written consents of a board or committee.